Access controls and usage guidelines are two components of the AI governance framework in Anthropic's Enterprise AI Transformation Guide for Life Sciences. Access controls determine who can use AI systems and what data they can reach, with role-based permissions aligned to responsibilities and data sensitivity. Usage guidelines clarify acceptable applications and explicitly prohibit problematic ones, such as putting confidential IP or patient data into public AI models or making consequential decisions without human review.